# Questions and answers: Claude Code on Windows, WSL and VS Code (April 2026 releases)

**Do I have to install Git for Windows before using Claude Code?**
No, provided you run 2.1.120 or later. That release, dated April 28, 2026, dropped the requirement for Git for Windows (Git Bash).

**Which shell does Claude Code use if Git Bash is missing?**
PowerShell. When Git for Windows is absent, Claude Code 2.1.120 uses PowerShell as its shell tool.

**Can PowerShell commands be auto-approved the way Bash commands are?**
Yes. Claude Code 2.1.119 (April 23, 2026) allowed PowerShell tool commands to be auto-approved in permission mode, which brought them in line with Bash behavior.

**My administrator manages settings on Windows, but I work in WSL. Can those settings reach me?**
They can through a policy key. Version 2.1.118 (April 23, 2026) added `wslInheritsWindowsSettings`, which lets WSL on Windows inherit the Windows-side managed settings.

**What does `/usage` show in the VS Code extension?**
Release 2.1.120 changed it to open the native Account & Usage dialog. Earlier it returned the session cost as plain text.

**How do I choose the language for voice dictation in VS Code?**
Use the `language` setting in `~/.claude/settings.json`. Dictation in the VS Code extension began respecting that setting in 2.1.120.

**How can I tell which of these changes I have?**
Print the installed version and compare it with the numbers above:

```bash
claude --version
```